An employment counsel at a software company asked for a letter to a former employee who kept company property. She looks in the folder, finds no Word document yet, and wonders whether something failed.

Nothing failed. The `/demand-draft` skill in Anthropic's litigation-legal plugin, from the claude-for-legal GitHub repository, tells Claude to put review before file creation. Claude first shows the demand letter draft in chat as readable plain text, so she can read it and request edits. Claude revises, shows the text again, and keeps iterating on her changes. Only once she approves the draft does Claude write the final .docx to disk, as `draft-v[N].docx` in the demand's folder, where `[N]` is the version number. To get the file, she finishes her edits in the conversation and gives her approval.